The claim-extraction prompt in the Clinical Trial Forecast skill (Anthropic's anthropics/life-sciences repository) defines what each extracted entry holds. There is one entry per checkable claim. The `claim` field contains the report's text verbatim, and the prompt adds "Do not paraphrase." The `context` field contains the surrounding 1-2 sentences. An entry also records the section name and the kind of claim.